**How to weigh subagents against lower effort on Claude Opus 5.5**

Before adding Claude Haiku 5.5 subagents under a Claude Opus 5.5 orchestrator on Claude Managed Agents, compare them with a single-model option: lowering effort, the setting that trades intelligence for cost. The numbers below come from Anthropic's internal benchmark of 134 repository coding tasks.

1. **Measure the model alone at two effort levels.** At its default, `medium`, Claude Opus 5.5 passed 72.1% of attempts for $4.78 USD each. At `low` it passed 63.0% for $1.84 USD each. The lower setting cut cost by 62% and the pass rate by 9.1 percentage points.

2. **Draw a line between the two results.** Sending some share of tasks to `low` and the rest to `medium` lands on a straight line joining those points. The line is calculated; Anthropic did not run such a split.

3. **Place the subagent setup against the line at its own cost.** With orchestrator and subagents both at `medium`, the setup using a delegation system prompt passed 0.5 points more than the line (interval 2.3 fewer to 3.2 more). Without the prompt it passed 1.1 more (1.2 fewer to 3.3 more). Both intervals include zero, so the subagent setups were neither above nor below the line.

4. **Compute cost per passed attempt.** Claude Opus 5.5 alone paid $6.63 USD per pass at `medium` and $2.92 USD at `low`, the lowest of the four. Subagents fell between, at $4.86 USD with no added prompt and $4.81 USD with the delegation prompt.

On these tasks, subagents reached a cost and pass rate statistically indistinguishable from a mix of the two effort levels.